# Diagnosing a Zoom rate limit error: a decision guide

Zoom can refuse a request for several distinct reasons. The questions below follow the rate limiting guide in the Zoom plugin of Anthropic's knowledge-work-plugins repository.

**Does `X-RateLimit-Type` say `QPS`?** Then a per-second limit was reached. `X-RateLimit-Reset` holds a Unix timestamp for when it resets. The guide's example:

```
HTTP/1.1 429 Too Many Requests
X-RateLimit-Category: Light
X-RateLimit-Type: QPS
X-RateLimit-Limit: 80
X-RateLimit-Remaining: 0
X-RateLimit-Reset: 1705312800
```

**Does it say `Daily-limit`?** Then the daily allowance is spent, and `Retry-After` gives the reset as an ISO 8601 datetime:

```
HTTP/1.1 429 Too Many Requests
X-RateLimit-Category: Heavy
X-RateLimit-Type: Daily-limit
X-RateLimit-Limit: 60000
X-RateLimit-Remaining: 0
Retry-After: 2025-01-20T00:00:00Z
```

In both responses, `X-RateLimit-Category` names the category, which can be `Light`, `Medium`, `Heavy` or `Resource-intensive`. `X-RateLimit-Limit` is the maximum for the current window, and `X-RateLimit-Remaining` counts the requests left.

**Does the message mention concurrent requests?** Zoom enforces single concurrency, which the guide calls lock-key, on certain resource operations. Only 1 concurrent DELETE is allowed on the same userId, and a POST to `/v2/users` blocks GET/PATCH/PUT/DELETE until it completes. The error looks like this:

```json
{
  "code": 429,
  "message": "Too many concurrent requests. A request to disassociate this user has already been made."
}
```

**Is the code acting repeatedly for one host or one registrant?** Check the per-user daily limits, which are separate from the account-level ones. A user may create or update meetings and webinars 100 times a day. Each registrant is limited to 3 additions and 10 status updates a day. These counters reset at 00:00 UTC.